`Edit`, `Write`, and `NotebookEdit` carry a restriction in a Claude Code background session that Claude isolates. Such a session starts in your working directory and moves into its own git worktree before editing. Until Claude has made that move, the three tools refuse main checkout paths under the current directory. The restriction concerns sessions that Claude isolates, as opposed to those for which the worktree is skipped or isolation is turned off.